Wiring receipts are the checks that establish serving identity and wiring before any arm (a configuration under test) of a Claude eval is believed. The model id is recorded from the response, not from the config. Usage fields are confirmed present for each case, and the eval is run on a surface that reports them. In a cost-reduction search, a result that comes without these receipts is not evidence.